**Confirming that one EFS capability is available**

To confirm that a customer's traffic may use a particular Enterprise Frontier Safeguards (EFS) capability, such as an encryption key through `cmek`, a platform has to look at that feature's own `status`. The overall status is not enough, because a feature can go `inactive` with no change to it. On the Claude Platform user profile, the per-feature values sit in `programs.efs.features`, while the overall value that may stay `active` is `programs.efs.status` (C# and Go: `Programs.Efs.Status`).